**Q: If I tick a permission in the Access list on Claude's Microsoft 365 card, does that grant it? Or do I still have to touch Entra?**

You still have to do the Entra side. The **Access** picker on the Microsoft 365 card of the Claude for Government Config page controls which Microsoft Graph delegated permissions Claude Desktop requests when a member signs in. A delegated permission lets the application act on a member's behalf, limited to what that member can already do.

Every permission you select must also be added and approved on the Entra app registration, under **API permissions** followed by **Grant admin consent**. The picker can't be left empty, either: at least one permission must be selected.